Some services use authentication headers of their own. A Claude Code plugin can supply them in the `headers` object of its Model Context Protocol (MCP) server entry, with values taken from environment variables:

```json
"headers": {
  "X-Auth-Token": "${AUTH_TOKEN}",
  "X-User-ID": "${USER_ID}",
  "X-Tenant-ID": "${TENANT_ID}"
}
```

The same mechanism carries `"X-API-Key": "${API_KEY}"` and `"X-API-Secret": "${API_SECRET}"`. The authentication reference in the plugin-dev toolkit's mcp-integration skill calls the first pattern custom headers and the second API keys, an alternative to Bearer tokens.